An empty sign-off field looks like data loss to a new engineer at an audiobook publisher, so her job alerts on every one. In the Compliance API's Security posture decision table, a `null` `attestation` is often a Match that needs no action, depending on the newest stored Activity Feed activity for the control:

- `lapsed`: a Match.
- `cleared`, or no stored activity at all: a Match, unless `status` is `failed` with a `null` `current_value`, which is a Look into.

One more Match involves an attestation that is still shown. When the newest activity is `lapsed` with Accepted risk (`accepted_risk`), the response may carry an attestation with the earlier activity's time and a `state` of `check_passing` or `setting_changed`. That agrees with the log as well, so her job can stay quiet.